The Claude for Manufacturing supplier-quote-request skill explains why quality clause sets from different customers, meaning each customer's requirements for a supplier to ship a part, must not be merged. It says merging fails in both directions. Taking the union quotes the most expensive requirements onto every unit, so the price is wrong and the plant "loses money quietly forever." Taking the intersection sources parts that cannot legally ship to the stricter customer, which the skill calls a nonconformance manufactured on purpose.